After installing `@anthropic-ai/sdk`, Tomasz, who automates price checks for a bicycle shop, searches the package for something that launches Chrome so Claude can browse. He finds nothing that opens a window, and nothing that lists which sites are allowed.

That is expected. For the beta browser toolset (`browser_toolset_20260801`), the Anthropic TypeScript SDK ships no browser driver and no URL policy. It ships the abstract class `BetaAbstractBrowserToolset20260801`, and Tomasz writes a driver, the code that actually reaches a browser, as a subclass of it:

```ts
export class MyBrowser extends BetaAbstractBrowserToolset20260801 {
  // members such as navigate and screenshot go here
}
```

The rule for which addresses may be opened is also his to write and pass in as `urlPolicy`. For a starting point, an example driver for the Chrome DevTools Protocol is in the `anthropics/claude-quickstarts` repository on GitHub.